A student named Leo sees this while using Claude Code through an editor extension, then searches the web for what "code 1" means:

```text
Error: Claude Code process exited with code 1
```

The number won't answer his question. `Claude Code process exited with code N` is a wrapper error, printed by the program that launched Claude Code, such as the VS Code extension or an Agent SDK application. It says only that the underlying `claude` process ended with a non-zero exit code, not what failed. The real error is in the process's own output. The wrapper appends that output to the message when it captured any, and otherwise keeps it in its logs. In VS Code, Leo follows the **Show logs** link shown with the error, called **View output logs** before extension v2.1.334.